**Q: I came across a Sales/BD option for tear sheets in the S&P Global plugin. What is it actually for?**

It prepares a sales or business development team for a client meeting. The Sales / Business Development tear sheet is one audience type of the tear-sheet skill in the partner-built S&P Global plugin, kept in the GitHub repository anthropics/financial-services. A tear sheet is a short formatted profile of one company, and this version is a briefing document with three emphases: understanding the prospect's business, seeing what its leadership is publicly prioritizing, and finding angles that connect the seller's product or service to the prospect's needs. Its instructions live in `plugins/partner-built/spglobal/skills/tear-sheet/references/sales-bd.md`.